A live coding tutor depends on quick replies, and its requests to Claude Opus 5.5 carry a setting that asks for higher speed. The developer plans to swap the model ID to `claude-opus-5-6` on Friday and assumes the setting will be ignored wherever it can't be honored.

That setting is fast mode, requested with `speed: "fast"`. If fast mode isn't available for a Claude Opus 5.6 request, sending `speed: "fast"` returns an error. Availability therefore needs checking before the switch. Claude Opus 5.6 has fast mode on Claude Models on Google Cloud (Anthropic managed) and on Claude Models on Google Cloud (Google managed).

If the tutor runs somewhere that lacks fast mode for Claude Opus 5.6, the developer can use Claude Opus 5.5 or remove `speed` to run at standard speed.